One salesperson asks Omar, an Owner of a Claude Enterprise organization, to let a blocked plugin update through so that she can try it out. Omar assumes he'd be making an exception for her alone while the rest of the team stays on the earlier version.

That isn't how an allow works in Claude's skill and plugin security scanning. Allowing a version past the scan applies to everyone in the organization who has access to that skill or plugin. When the version is an update waiting to replace an earlier one, members get the update. Omar's click would therefore move the sales team members who have access onto the new version. Before deciding, he should read the files, and he should allow the version only if he trusts its source.